Imagine noticing an API key in an old memory only after its store has been retired. In Claude Managed Agents the fix is still available: through the API, the memory can be read and deleted, and the earlier versions affected can be redacted. The entire store can also be deleted. These abilities survive on an archived memory store, even though it accepts no new or updated memories. The memory store feature is in public beta.